**Q: My Claude apps gateway container just dies on startup. It never says it's listening. Where do I even look?**

Read the last line the gateway wrote to stderr. The Claude apps gateway, the self-hosted service that sits between Claude Code clients and your model provider, logs its boot sequence there. On a fresh database, a healthy start shows a `config.load` event, a message about waiting for the migration lock, the migrations being applied, and finally a line like this:

```text
[gateway] 2026-06-10T17:03:21.512Z info claude gateway listening on http://0.0.0.0:8080
```

When the process exits before `claude gateway listening on` appears, boot did not finish, and the final stderr line names the problem that stopped it.